The manager of a driving school sees that his ad dashboard claims far more sign-ups than his customer database recorded, and he asks which number is right. The growth-pulse skill in Anthropic's Small Business plugin answers with a rule it calls "attribution honesty." Ad platforms report conversions they claim, while the CRM reports leads it received. The skill holds that these rarely agree and that the gap is not a bug.

Claude is told to report both numbers and name the gap rather than pick the flattering one. The same rule covers email. Revenue that Mailchimp attributes to its campaigns is Mailchimp's claim, sitting beside the ad platform's claim and the CRM's record. His brief reports it as the email channel's own number, names the gap, and never folds it into a single blended figure.